**Scope and resources in the "Agent Integration" example**

The "Agent Integration" example command, `commands/deep-review.md` in Anthropic's plugin-dev command-development skill for Claude Code plugins, spells out what its code-reviewer agent will do and what it can use. The scope has five parts: static analysis, security audit, performance review, best practices and documentation check. The resources are plugin files, listed by portable `${CLAUDE_PLUGIN_ROOT}` path:

```markdown
The agent has access to:
- Plugin's linting rules: ${CLAUDE_PLUGIN_ROOT}/config/lint-rules.json
- Security checklist: ${CLAUDE_PLUGIN_ROOT}/checklists/security.md
- Performance guidelines: ${CLAUDE_PLUGIN_ROOT}/docs/performance.md
```